```text
the effective fallback request for '{entry}' is invalid with `fallbacks[].{field}` overridden: {reason}
```

The "effective fallback request" in this 400 error is the Claude API request with a `fallbacks` entry's settings applied. Server-side fallback, the beta that retries refusals on other models, returns the error when that combined request isn't valid for the entry's model. Follow the text in `{reason}` to change the entry's field.